**Stopping on a malformed allowlist entry**

So that a typo can't be mistaken for a working allowlist, the TypeScript MCP server for Claude Managed Agents in the anthropics/claude-quickstarts repository stops when it meets a bad entry. The usual causes are a typo or a stray value separated by a space. Valid entries are `agent_…` IDs with commas between them. The setting involved, which limits the agents reachable through the server, is named in the error itself: `ALLOWED_AGENT_IDS has an entry that is not an agent ID`.